A freelance web developer runs a coding agent on his laptop. When he starts a second task, his editor slows down, and he still has to check every change by hand before trusting it. He wonders whether his setup is at fault or whether this is a known limit.

The description of Cursor's Code with Claude session, "Giving coding agents their own computers: how Cursor built cloud agents," names this problem. It says that local agents hit a ceiling in three ways: they compete for the developer's machine resources, they can't verify their own work, and they bottleneck at one or two tasks at a time. Cursor's response, presented by Alexi Robbins, was to give each agent its own isolated virtual machine, where it can write code, spin up browsers and test its own changes.